Project Glasswing is an Anthropic program that put Claude Mythos Preview, and its successor Claude Mythos 5, in the hands of a small group of organizations securing the world's most critical software. In an announcement dated August 21, 2026, Anthropic said it had launched the project in April. By Anthropic's account, the project gave defenders a window of time to find and fix vulnerabilities before models with similar capabilities became generally available or reached malicious actors.